**Q: I mostly write TypeScript, but I've inherited Ruby, PHP and Python scripts that call Claude. Is the syntax for enabling two betas really different in each one?**

The differences are small. All four Claude SDKs take the names of beta (experimental) features in a list called `betas` and send the `anthropic-beta` header for you.

| SDK | Beta namespace | Two betas |
| --- | --- | --- |
| TypeScript | `client.beta` | `betas: ["feature1", "feature2"]` |
| Ruby | `client.beta` | `betas: ["feature1", "feature2"]` |
| Python | `client.beta` | `betas=["feature1", "feature2"]` |
| PHP | `$client->beta` | `betas: ['feature1', 'feature2']` |

Ruby matches the TypeScript form that you already know. Python swaps the colon for an equals sign. PHP keeps the colon and reaches the namespace as `$client->beta`. The names `feature1` and `feature2` stand for the exact beta names that each feature's documentation states.